**When background work follows the main model on Google Cloud**

Background tasks in Claude Code, like generating session titles, go to the default Sonnet model on Google Cloud's Agent Platform (previously Vertex AI), yet sometimes they run on the main model instead. That switch happens once a primary model has been selected. The `--model` flag, the `ANTHROPIC_MODEL` variable and the `model` setting are all selections, as is a session that starts on the `ANTHROPIC_DEFAULT_MODEL` model. One less obvious trigger exists because the built-in Sonnet might not be enabled in a project steering its own Opus: `ANTHROPIC_DEFAULT_OPUS_MODEL` set without `ANTHROPIC_DEFAULT_SONNET_MODEL`.